**Speaking tips for Claude voice mode**

Claude voice mode, the beta feature for spoken conversations with Claude, is designed to follow natural speech patterns, so users do not need to speak slowly or add artificial pauses. For a question with several parts, it can help to ask the parts one at a time instead of all at once. Interrupting is also supported: if Claude is going in the wrong direction, the user just starts talking, and Claude stops and listens.